Reviewing a contractor's Claude Code plugin, Lena, a platform engineer, sees file locations written out in full for the contractor's own laptop. She wants paths that are not tied to one machine, and she also wants to know which file acts as the plugin's manifest.

The README of the plugin-structure skill, part of the plugin-dev toolkit in anthropics/claude-plugins-official, names both pieces. Portable path references in Claude Code plugins use this variable:

```
${CLAUDE_PLUGIN_ROOT}
```

The plugin manifest is this file:

```
plugin.json
```

For details Lena can turn to the same skill. Its SKILL.md covers `${CLAUDE_PLUGIN_ROOT}` usage and the `plugin.json` fields, and its reference file manifest-reference.md includes path resolution rules. Asking about `${CLAUDE_PLUGIN_ROOT}` usage or needing to "set up plugin.json" are both listed as triggers that make Claude Code activate the skill.